**Two credentials, one set of hosts: tidying up after a refused update**

Say credential A in a Bundle is edited to use the `allowed_hosts` and `path_prefixes` that credential B already has. The update is refused, and A goes on with the hosts and paths it had before. If B is the same type and should be replaced, read B first (its secret might be another person's and isn't restorable), write your secret and settings to B, and then delete A if you like. The refusal is `credential_already_exists` (`409`) in the Claude Tag API, which is in beta for Claude Enterprise organizations only.